**Q: Our service still sends `claude-opus-4-5-20251101` to `/v1/messages`. I pinned the dated ID on purpose, so I'm safe from retirement, right?**

No. The dated ID is deprecated along with the undated one. In the Claude Messages API, both `claude-opus-4-5` and `claude-opus-4-5-20251101` reach end-of-life on January 22, 2027. Anthropic's recommended replacement is `claude-opus-5-5`, so switch the `model` field in your request body before that date:

```json
{
  "model": "claude-opus-5-5",
  "max_tokens": 1024,
  "messages": [{"role": "user", "content": "Hello, Claude"}]
}
```

More information on deprecations is at https://docs.anthropic.com/en/docs/resources/model-deprecations.